# Recipe: turn job callbacks into tool results in Python

A job service posts output to your application in pieces, and each piece belongs to an async tool call on the Claude Messages API. Such a call already has its first result, with `status: "running"`. What follows are late results, further `tool_result` blocks for the same `tool_use_id`.

```python
def build_message(pending, user_text=None):
    # pending: {tool_use_id: [(text, status), ...]}, oldest first
    content = []
    for call_id, outputs in pending.items():
        content.append({
            "type": "tool_result",
            "tool_use_id": call_id,
            "content": "\n".join(text for text, _ in outputs),
            "status": outputs[-1][1],
        })
    if user_text:
        content.append({"type": "text", "text": user_text})
    return {"role": "user", "content": content}
```

**One block per call.** A message can hold only one result for each call, so the pieces are joined with line breaks. The block takes the `status` of the newest piece: two `running` pieces followed by a `completed` one produce a `completed` block. Never feed a call's first running result into `pending`, since late output must not be merged with it.

**Text last.** The user's words are appended after every `tool_result` block, which any `user` message requires. Dictionary order is harmless because the results need no order among themselves.

**What callbacks may contain.** The recipe handles text, but a running or late result accepts the same `content` as any `tool_result` block, apart from `tool_reference` blocks. A tool that returns those skips this path. Let it finish, then send the blocks in one final result that is the call's first.

**Trust.** A callback that begins with the right job ID is still tool output. The ID can help Claude match output to a call, and it says nothing about safety, so handle the late result as untrusted.